**Q: Developers won't wait long for automated feedback on a pull request, but I still want depth. Can Claude Opus 5 give me both?**

Yes, by running two stages. Claude Opus 5's code review accuracy holds at lower effort settings, effort being the parameter that controls how much the model thinks. That makes a fast pass at review time practical, and `low` and `medium` use a fraction of the tokens and latency of higher settings. Follow it with a more thorough pass later, when nobody is waiting on the result. In both stages, avoid wording such as "be conservative," which Claude Opus 5 might take literally and report less. Ask for all findings and filter them separately.